Cloning a repository and posting review comments are both things Claude does over the network during an Anthropic-hosted Claude Code session. With a self-hosted GitHub Enterprise Server (GHES) instance, available on Team and Enterprise plans, those actions depend on Anthropic infrastructure being able to reach the instance. A firewall in front of GHES can block that access. The network requirement in that case is met by allowlisting Anthropic's outbound IP addresses.